**Q: What exactly got added to the meal plan prompt in the Building with the Claude API course that made its score jump?**

Six numbered guidelines, each telling Claude what the meal plan should contain:

```
Guidelines:
1. Include accurate daily calorie amount
2. Show protein, fat, and carb amounts
3. Specify when to eat each meal
4. Use only foods that fit restrictions
5. List all portion sizes in grams
6. Keep budget-friendly if mentioned
```

These are output quality guidelines: they describe the finished response rather than steps for reaching it. The last one is conditional, applying only when a budget is mentioned. With this list added, the prompt's evaluation score in the Claude Academy course went from 3.92 to 7.86.